A world languages teacher has saved a short profile of her values, concerns and goals for use with AI. She has also learned four AI fluency terms, but the terms and her profile still feel unconnected.

The last step of the context document exercise in Claude Academy's AI Fluency for K-12 Educators course links them by tagging the document to the 4Ds. She skims her finished context document, the reusable text that gives AI background about her, and marks which values, concerns or goals map to each competency: Delegation (deciding what humans versus AI should do), Description (communicating effectively with AI), Discernment (critically evaluating AI's work) or Diligence (taking responsibility for AI use). She can then reflect on which competency showed up most and what that says about her current relationship with AI.